**A shortcut that can't be reversed**

Under deadline for a regional bank's branch-locator chatbot, Wei opens Anthropic's Verification Portal to connect a cloud account and sees "You have view-only access here". There is no **Link account** button. A coworker suggests signing in to a different organization of theirs, where the button might show up.

Wei should decline. Switching to another organization to get the button is a mistake, because she can't move the link afterward, and it would sit in an organization she didn't intend.

Two proper routes exist. She can ask someone who is an admin of all the organizations that are linked to hers in the portal to link the account. She can also contact Anthropic support.